**Q: My Claude cost search passed at low effort. Since quality doesn't always rise with effort, don't I need to test the same model's higher settings before ruling them out?**

No. In an eval-driven walk over Claude model tiers (rows) and effort levels (columns), dropping the rest of a row after a pass is a cost argument. The passing cell becomes the incumbent, and the goal is the cheapest cell that clears the quality floor. Each higher-effort cell in that row costs more than the one that passed, so it loses to the incumbent whether it would clear the floor or miss it. Because the rule assumes nothing about quality, it still holds when scores move non-monotonically with effort.